**Testing an external key from the command line with an Anthropic API key**

To test an external key config against your KMS (key management service) from a shell, set `EXTERNAL_KEY_ID` to the External Key's ID and `ANTHROPIC_API_KEY` to your API key, then send an empty POST:

```bash
curl https://api.anthropic.com/v1/organizations/external_keys/$EXTERNAL_KEY_ID/validate \
    -X POST \
    -H 'Content-Length: 0' \
    -H 'anthropic-version: 2026-10-21' \
    -H "Authorization: Bearer $ANTHROPIC_API_KEY"
```

No JSON payload is sent, which matches the `Content-Length: 0` header. The command invokes the Claude API's Validate External Key endpoint.